**What `Blocked: Only SELECT queries are allowed` shows in Claude Code**

When a database subagent in Claude Code is asked to run an `UPDATE` statement and sees `Blocked: Only SELECT queries are allowed`, its write filter has worked. The validation script matched a SQL write keyword, printed that text to stderr and exited with code 2, and Claude Code refused the command. Requesting an `UPDATE` is therefore the way to confirm that the subagent's `PreToolUse` hook is active. The message and the block come from these two script lines:

```bash
echo "Blocked: Only SELECT queries are allowed" >&2
exit 2
```